Each time hobbyist game developer Ines imagines using an AI coding assistant, she pictures explaining her project again from scratch. She would like an arrangement that lasts and that already reflects the project she is working on.

The Anthropic webinar "Claude Code in an Hour: A Developer's Intro" takes up this subject for Claude Code, a tool that lets developers delegate coding work from the terminal. It shows how three things help a developer build a persistent, project-aware setup from day one: `CLAUDE.md`, smart prompting and structured workflows.

"Persistent" speaks to Ines's wish for something that lasts, and "project-aware" to her wish for a setup that reflects her game's codebase. To see how the three pieces are used, she can watch the session on demand. It is built for developers with some coding experience who are new to Claude Code.